**In what order does the EFS S3 Terraform build things? Specifically, do Anthropic's roles exist before the bucket is locked down?**

The five retained-data roles come last. The Terraform file for a customer-held bucket with Enterprise Frontier Safeguards (EFS) on Claude Platform links its resources with `depends_on`:

1. Ownership controls: `BucketOwnerEnforced`
2. Public access block: all four settings `true`
3. Versioning: `Enabled`
4. Default encryption: `aws:kms` with the file's own key and `bucket_key_enabled = true`
5. Lifecycle rules
6. Four S3 Inventory configurations
7. The bucket policy
8. The five roles for retained data

Everything in steps 1 to 7 has `prevent_destroy = true`. That protection lasts only while the block stays in the file; delete a block and the next apply destroys what it describes.